# Briefing: Workflow Tools in the Elastic Cloud Serverless Plugin for Claude

**Subject.** The Claude marketplace carries a plugin called Elastic Cloud Serverless, listed under the line "Search, Observe, and Protect your Elasticsearch Data." Its purpose is to connect Claude to a user's Elastic Cloud Serverless project for natural-language search and analysis of data, and it is powered by Kibana's MCP Server. Orchestrating workflows is one of the activities its listing advertises.

**Scale.** Twelve of the plugin's 21 listed tools have a form of the word "workflow" in their names. Five use the `platform_core_` prefix and seven use `platform_workflows_`.

**The five core tools.** One name concerns generation: `platform_core_generate_workflow`. Two concern running a workflow: `platform_core_execute_workflow` and `platform_core_resume_workflow_execution`. The last two refer to executions and their status: `platform_core_list_workflow_executions` and `platform_core_get_workflow_execution_status`.

**The seven `platform_workflows_` tools.** Five of these use the verb `get` after the prefix. They are `platform_workflows_get_workflow`, `platform_workflows_get_step_definitions`, `platform_workflows_get_trigger_definitions`, `platform_workflows_get_connectors` and `platform_workflows_get_examples`. The other two are `platform_workflows_validate_workflow` and `platform_workflows_workflow_execute_step`.

**Names that are easy to confuse.** The word `execute` occurs in a workflow tool under each prefix. `platform_core_execute_workflow` ends in `workflow`, while `platform_workflows_workflow_execute_step` ends in `step` and repeats `workflow` directly after its prefix. Likewise, `platform_workflows_get_workflow` is a separate tool from `platform_core_get_workflow_execution_status`, although both contain `get_workflow`.